**Q: How often should I expect thinking from `claude-fable-5-2` if I run it at `high` effort or above?**

Nearly all the time. Claude Fable 5.2 (`claude-fable-5-2`) thinks before almost every reply at `high` effort and at the effort levels above it. Effort is the Claude API setting for how many tokens Claude spends on the whole response, and it influences how often and how deeply Claude thinks. Note the word "almost": with adaptive thinking, Claude still determines per request whether to think, so an occasional reply without thinking is possible. Plan for the cost as well, since the full thinking is billed under any thinking `display` value.